**`analytics.skills.list` and `analytics.artifacts.list` (Anthropic Python SDK)**

`client.organization.analytics.skills.list(**params)` returns an organization's skill analytics as `SyncPageCursor[AnalyticsSkillActivity]`, using GET /v1/organizations/analytics/skills. `client.organization.analytics.artifacts.list(**params)` returns artifact analytics as `SyncPageCursor[AnalyticsArtifactActivity]`, using GET /v1/organizations/analytics/artifacts. These two Anthropic Python SDK methods sit directly under `analytics`, and neither one requires a positional ID. The variable `client` below is the SDK client.

```python
skills = client.organization.analytics.skills.list(**params)
artifacts = client.organization.analytics.artifacts.list(**params)
```